A travel-planning assistant stamps the current time into its instructions on every request and removes the booking tool once a trip is confirmed. The developer never touches old messages, so she assumes the conversation counts as unchanged when she tests Claude Fable 5.2.

The Claude API's prefix check looks wider than that. For each thinking block (reasoning that the model returned earlier), it tests whether anything ahead of that block differs from when the model produced it. Three parts of the request are covered:

- the `system` prompt
- the `tools`
- every earlier message

Her fresh timestamp alters `system`, and removing the booking tool alters `tools`, so both fall within the check. On Claude Fable 5.2 and Claude Mythos 5.2, a failed check means a 400 error. Keeping `system` and `tools` fixed for the whole conversation removes these two causes.